**`external_keys.validate` in the Python SDK**

`client.organization.external_keys.validate` is the Python SDK method for the Claude Platform Admin API call that validates an external key, the registered form of a customer-managed encryption key (CMEK). It takes the external key ID. A `status` of `failure` comes with an explanation in `error`.

```python
client = anthropic.Anthropic()

validation = client.organization.external_keys.validate("ekey_<id>")
print(f"status: {validation.status}")
print(f"error: {validation.error}")
```

Success looks like this:

```json
{ "type": "external_key_validation", "status": "success", "error": null }
```